Invalidity defenses in the infringement-triage skill, part of the ip-legal plugin in Anthropic's claude-for-legal repository, are items Claude must flag without opining on them. For utility patents the list is anticipation (§ 102), obviousness (§ 103), § 112 written description, enablement and definiteness, and § 101 subject-matter eligibility (*Alice* / *Mayo*). Claude also flags known IPR or PGR outcomes (inter partes review and post-grant review), known prior art and known prosecution history.